Rosa Wood inherited a laptop setup from a contractor, and Claude Code on it already had several plugin catalogs added. Before installing anything from them, she wanted to know where each one actually pointed, since a friendly name told her little.

Claude Code calls these catalogs marketplaces: a marketplace is where Claude Code fetches a plugin from. One shell command shows their origins:

```bash
claude plugin marketplace list
```

The output prints the source each marketplace was added from, such as a GitHub repository or a directory. This is the first check to make when reviewing a plugin before installing it, which matters because an installed Claude Code plugin can execute arbitrary code with the user's privileges. If Rosa later needs a plugin's source files and the details pane offers no link, the repository this command reveals is where she can look.